**In order, skipping the empty ones**

For users to follow a Claude Opus 5.6 response as it was produced, keep the blocks in the sequence the Messages API returned. Show all `text` blocks, and show a `thinking` block whenever it has content. That content is a summary rather than the model's original words, so it should go on screen and be used for nothing else. The summaries are requested with the `display` field of `thinking`, and asking for progress updates in the prompt is a further option.